**I've been looking at Docusign workflows. My understanding is that the Docusign plugin for Claude includes a tool to trigger one, and not only tools to list them. Correct?**

Correct. The Docusign plugin's listing in the Claude marketplace names four workflow tools, and one of them is `triggerWorkflow`. A related tool, `getWorkflowTriggerRequirements`, is named for the requirements of triggering a workflow. The remaining two are the list tools: `getWorkflowsList`, named for workflows, and `getWorkflowInstancesList`, named for workflow instances. In the order shown on the listing, the four are `getWorkflowsList`, `getWorkflowTriggerRequirements`, `triggerWorkflow` and `getWorkflowInstancesList`, and they are the last entries among the plugin's 24 tools.